"Edit limits" is where an admin sets a pooled group budget, a group's shared monthly amount, on Claude Enterprise plans (beta). In Organization settings > Usage, scroll to Spend limits, open the "By group/tier" tab, click the menu button in the group's row and select "Edit limits." Under Pooled monthly budget, select "Set amount"; a suggestion based on the group's recent usage is filled in and can be changed. Under Member monthly limit, click "Use" for the suggested limit or enter a value, then click "Save." A warning with an option to raise the member limit appears if it is too low for the pooled budget.